**Checklist for an error result from a tool**

A tool has ended in an error, and the application wants Claude to know. Two points need checking before the `tool_result` goes to the Claude Messages API. First, the `content` holds some text, because an empty or non-text error result isn't valid. Second, only one of the two marker fields is present: even a harmless-looking `is_error: false` can't sit beside `status`. Outside batch processing, where the `status` field is unavailable, the error is reported with `status: "failed"` and no `is_error` key, or with `is_error: true` alone.